A cost estimate that assumes one burst of reasoning per turn can miss several rounds when a Claude Sonnet 5.6 agent makes many tool calls, because Claude may reason again after any result. Every such round is charged first as output and afterward as input until the turn ends. Output limits need the same care, since `max_tokens` covers one request rather than the full loop. The Claude Platform feature to account for in both calculations is interleaved thinking, or thinking between tool calls.